Complaints have been arriving all morning at a university's IT office: things are slow. The operations analyst on duty cannot tell whether one application is struggling or several are, or how many people are feeling it.

The university monitors its applications with ZDX, Zscaler's digital experience product, and the Zscaler plugin for Claude offers two ways to use that data. The `zdx-analyze-application-health` skill analyzes the health of one or more monitored applications across the organization, using ZDX scores, metrics, and affected-user breakdowns, and it identifies which applications are degraded. The breakdowns of affected users speak to her question about who is hit. The plugin also has a slash command that analyzes application health across the organization using ZDX scores and metrics:

```
/app-health
```